A high school history teacher has spent an evening talking through a unit on trade routes with an AI assistant, and the chat now holds a plan she wants to keep working on. A chat transcript is awkward to mark up, and she would like the material as a file she can change.

The Goodnotes listing in the Claude marketplace is aimed at this step. Its tagline is "Turn AI insights into documents", and according to the listing, Goodnotes instantly converts AI conversations into editable Goodnotes files. The teacher adds it with the "Add to Claude" link on the listing page. The result is a Goodnotes file, which the listing says she can refine, annotate and share in the Goodnotes app.